A page that uses script tags instead of npm needs one view file plus shared dependencies to run a Zoom meeting. The embeddable Component View loads `https://source.zoom.us/zoom-meeting-embedded-{VERSION}.min.js`, and the full-page Client View loads `https://source.zoom.us/zoom-meeting-{VERSION}.min.js`. Whichever is chosen, lodash, redux-thunk, redux, react-dom and react must also be included from `https://source.zoom.us/{VERSION}/lib/vendor/`, with file names such as `react.min.js`. The placeholder takes the latest `@zoom/meetingsdk` version shown on npm, such as `3.11.0`. This is the CDN installation of the Zoom Meeting SDK for Web.

```html
<script src="https://source.zoom.us/{VERSION}/lib/vendor/react.min.js"></script>
```